Customers of a screenwriting assistant sometimes get a scene marked "complete" with little or nothing written. The client treats every idle signal as success, though the model may have declined the request.

In Claude Managed Agents (beta), a session emits `session.status_idle` when the agent has nothing more to do. On that event, treat the turn as refused if either `stop_details` or `stop_reason` has the type `refusal`. In Python:

```python
case "session.status_idle":
    refused = (
        (event.stop_details and event.stop_details.type == "refusal")
        or (event.stop_reason and event.stop_reason.type == "refusal")
    )
```

The check has a limit: a refusal that gives no details can look like an ordinary end of turn. The fields are `stopDetails` and `stopReason` in Java and PHP, and `StopDetails` and `StopReason` in C# and Go. Refusal handling is one of the steps to finish before moving an agent to a new model.